Task 3 of the initiating-coverage skill in anthropics/financial-services is Valuation Analysis. It requires the financial model built in Task 2 (Financial Modeling) and covers DCF, or discounted cash flow, and comparable companies. The result is a valuation and a price target for the equity research initiation report. Delivery takes two forms: a valuation analysis as a .md file, and Excel tabs added to the Task 2 file.